**I gave my agent an outcome to work toward, and now I'd like to show "checking results…" to users while it's being evaluated. How can I tell when that's happening?**

Claude Managed Agents (beta) reports outcome evaluation through three span events, the observability markers that wrap activity in a session. An outcome is the target you define for the agent with `user.define_outcome`.

- `span.outcome_evaluation_start`: evaluation has started, so show your indicator.
- `span.outcome_evaluation_ongoing`: a heartbeat sent while evaluation is in progress.
- `span.outcome_evaluation_end`: an evaluation cycle has completed.

Note the word "cycle". If the end event's result is `needs_revision`, another cycle follows, so your indicator may be needed again.